**`excludeDynamicSections` with `append` in the TypeScript Agent SDK**

`excludeDynamicSections: true`, paired with a shared `append` block on the `claude_code` preset, lets a fleet of agents reuse the same cached system prompt. The option moves per-user context into the first user message, where Claude may follow auto memory guidance less consistently. It needs `@anthropic-ai/claude-agent-sdk` v0.2.98 or later.

```typescript
import { query } from "@anthropic-ai/claude-agent-sdk";

for await (const message of query({
  prompt: "Triage the open issues in this repo",
  options: {
    systemPrompt: {
      type: "preset",
      preset: "claude_code",
      append: "You operate Acme's internal triage workflow. Label issues by component and severity.",
      excludeDynamicSections: true
    }
  }
})) {
  // ...
}
```